Rafael tests a Claude-based tool that sorts maintenance requests for a property company. His test asks "What kind of problem is this?" and gets back free-form sentences, so someone has to read every reply to score it.

Changing the question format can remove that work. The Claude Cookbook recipe "Building evals" (March 3, 2024) notes that clever design is often all that separates a task from an automatable eval, an eval being a scored set of test prompts. It recommends structuring questions so grading can be automated, with the condition that they stay true to the task. Reformatting questions into multiple choice is a common tactic. Rafael could list options such as plumbing, electrical and heating and ask for one of them. Each reply can then be compared with the expected answer in code, and the test still measures the sorting his tool performs.